**Design note: planning a support path for a Claude Enterprise organization**

An Owner rolling out Claude Enterprise has two decisions to make about how members get help.

**Who answers internal questions.** Requests about access, seats or features the organization manages, such as adding a seat or turning on a feature, belong with the organization first; this holds on both Team and Enterprise plans. Members usually find the right person under Settings > Account. If Owners have named an internal help contact, that contact appears there; if not, members see the Primary Owner. Naming a contact therefore directs these requests to the person chosen to handle them.

**Who reaches Anthropic's human support.** Admins and Owners keep human support access by default. On Enterprise plans, Primary Owners and Owners can also designate support contacts, members who reach human support without being given an Owner role. A support contact chatting with Fin, Anthropic's AI support bot, gets the option to wait for a human. Other members are handled by Fin, and when their issue needs escalation, a Primary Owner, Owner or support contact reaches out for them.

**How escalations stay shared.** A conversation opened in the support messenger includes only the person who opened it. A support contact escalating for a colleague can reply from the conversation's email thread and cc the affected user or an IT admin, whose replies then become part of the same conversation.

**What the plan cannot include.** Anthropic's support is written, delivered through the messenger and email, with no phone, video or live chat channel. When an Enterprise customer needs a live working session, the way to arrange it is through the Anthropic account team.